Skill 2, Risk Assessment and Assumption Analysis, in Anthropic's bio-research plugin tells Claude to begin with Phase 1, the phase titled Extract Project Assumptions. Claude opens by asking the user for three things: the project summary from Skill 1, project timeline expectations, and what concerns the user most about the project. Skill 1 is the earlier step that produces the Problem Ideation Document, on which Skill 2 builds directly.